Before reanalyzing a decade of soil and harvest reports, a farming cooperative's data engineer wants a price for running the job asynchronously on a Claude Fable or Claude Mythos model. The Batch API, which takes 50 percent off input and output tokens, fits because the reports can wait.

Batch prices per million tokens fall into two groups:

| Models | Input | Output |
| --- | --- | --- |
| Claude Fable 5.2, Claude Mythos 5.2 | $4 | $20 |
| Claude Fable 5.1, Fable 5, Mythos 5.1, Mythos 5 | $5 | $25 |

Access differs even where prices match. Claude Mythos 5.2, 5.1 and 5 are limited-access models, open only to organizations verified through one of Anthropic's verification programs, such as the Cyber Verification Program. An organization requests access by applying to the program that covers its use case. Without that verification, the engineer budgets on a Fable row.